With twenty Claude Code sessions in the background, Devon returns from lunch and reads every row to work out which ones are stuck waiting for an answer.

Filters in agent view, the research-preview screen that `claude agents` opens, do that scan for him. When the dispatch input at the bottom starts with a filter, the list narrows as he types:

| Filter | Shows |
| :- | :- |
| `s:blocked` | Everything waiting on him |
| `s:working` | Sessions in the working state |
| `s:ready` | Sessions under the `Ready for review` group header |
| `a:<name>` | Sessions running the named agent |

The general form `s:<state>` accepts either a session state or a group header. After lunch, `s:blocked` is the one Devon needs. When he wants only the sessions running a particular agent, he types `a:` followed by that agent's name.